The `gte`/`lt` pairing in window polling of Anthropic's Compliance API Activity Feed makes consecutive windows meet exactly. `created_at.gte` is the lower bound, `created_at.lt` is the upper bound, and each window's `lt` timestamp is reused as the next window's `gte`:

```text
window 1: created_at.gte=2026-04-20T09:00:00Z  created_at.lt=2026-04-20T09:30:00Z
window 2: created_at.gte=2026-04-20T09:30:00Z  created_at.lt=2026-04-20T10:00:00Z
```

The windows tile with no gap and no overlap. An activity indexed after its own window has closed is still missed, because it never appears in a later window.